**Skills that arrive with the cloned code**

When a remote or containerized agent works on a clone of a repository, any skills kept in that repository come along with the clone. The agent can locate them by walking the repo's directory tree, and being inside a sandbox does not prevent this. The condition is that the agent really is operating on a cloned repository. In Agent Skills terms these are project-level skills, often the simplest case for cloud-hosted and sandboxed discovery.